**The `"aws"` form of `provider_config`**

`{"type": "aws", "kms_arn": "<key-arn>"}` is the `provider_config` that describes a customer-managed encryption key (CMEK) held in AWS KMS. The `kms_arn` field holds the key's ARN. In the Python SDK, the dictionary is passed to the Claude Platform Admin API's create call:

```python
client = anthropic.Anthropic()

external_key = client.organization.external_keys.create(
    display_name="<friendly-name>",
    geo="us",
    provider_config={"type": "aws", "kms_arn": "<key-arn>"},
)
```

This call is for Claude Platform. Organizations on Claude Platform on AWS follow their own CMEK setup steps.